**Entry-level `"fast"`: no drop to standard speed**

`"fast"` on a fallback entry restricts that attempt to fast speed only. It applies to Claude API server-side fallback, which offers a refused request to other models, and it has two failure cases:

- The entry's model has no fast mode: the whole request returns a 400 error.
- Your fast mode limit on that model is 0 or already reached: the response is the previous refusal.

Neither case produces a standard-speed attempt on that model.